**Decision guide: choosing a model and effort level the way Block does**

These points reflect the views that Bradley Axen, Head of AI Capabilities at Block, gave in an October 2026 interview with Anthropic.

**If the problem is big, use Claude Fable 5.** Axen said Fable's frontier intelligence is most valuable there. Its release was, in his view, a big step change in the size of problem one could tackle at once, although a lot of models had since started to close the gap and Opus was also very good.

**If the work is code-change detail, look to smaller models.** Axen could not recall an earlier moment, since Block began using LLMs for code, when the answer was anything other than "use the most frontier model 100% of the time."

**If the task is trivial, keep Fable off it.** Block gave everyone in a technical role full access to the most frontier models so as to work at the edge of what's possible, but Axen judged a README typo fix with Fable a very bad use of resources. Block had been building an auto-selector to help employees pick which model to use, and when.

**When setting effort, test it.** Effort levels include low, medium, high and xhigh. Axen said a model at xhigh feels almost like a different model from the same one at medium, and that Fable on low might beat another model on xhigh. He therefore sees a grid rather than a spectrum, and Block checks every effort level of every model for each use case it benchmarks.

**When advising others, be explicit.** Axen wanted recommendations as clear as "Use this model on high as the default for this kind of task," applied automatically by tools as far as possible, with experts free to explore.